Trying the Claude docs' examples with your own Developer API key depends first on the key's scope. An organization-scoped key works in several workspaces, so each Claude API example has to name the workspace to use. Beyond that, SDK examples, CLI examples and cURL examples that send `x-api-key` need no code changes. All of them take the key from one environment variable, so the setup step is to put the key in `ANTHROPIC_API_KEY`.